**Getting a YOLO model into ONNX, TensorRT or CoreML**

ONNX, TensorRT, CoreML, Core AI, OpenVINO, LiteRT and NCNN are among the export targets for Ultralytics YOLO models. An export can be started in the Export tab of Ultralytics Platform, from the command line, or in Python:

```
yolo export
```

```python
model.export()
```

For exporting or deploying by these routes, the Ultralytics YOLO plugin on the Claude marketplace provides the `yolo-export` skill.